SDK middleware from Anthropic, the interceptor hook around the SDK's requests and responses, has a status that varies by API:

| API | Status | Models | Platforms |
| --- | --- | --- | --- |
| Messages API | Available | All | Every supported platform, including the Claude API, Amazon Bedrock and Microsoft Foundry |
| Managed Agents | Beta | All | Claude API, Claude Platform on AWS, Claude Models on Google Cloud (Anthropic managed) |

With Managed Agents, middleware sees your client's API calls and not the agent's internal model calls.